**Keeping fallback sign-in requests out of 30-day retention**

Suppose an organization with legacy zero data retention (Legacy ZDR) on the Claude API needs one workspace with 30-day retention, but wants to avoid retaining requests from people who never picked a workspace. Such requests exist because certain apps accept a Claude Console sign-in with no workspace selection. They land in the default workspace, so retention turned on there applies to them. The fix is to leave the default workspace alone and select **Standard data retention** for another workspace.